The team behind a tabletop-game narrator already has a working loop that replaces the entire chat with a Claude-written summary. They now want the players' latest moves left intact, and they fear a rewrite.

The change is small. Keep-tail compaction, a beta on Claude Platform (header `compact-2026-09-04`, select models), preserves recent turns word for word after the summary. It differs from the ordinary on-demand compaction loop in two places:

1. **What goes into the compaction request.** The plain loop sends the whole history. Keep-tail sends only the older messages.
2. **What follows the compaction block**, meaning the summary that the API returns. The plain loop replaces the history with the returned message. Keep-tail uses the returned message followed by the kept turns.

Everything else stays. The check that `stop_reason` is `"compaction"`, the rules for continuing from the summary, and every request after the swap are unchanged.